`2025-11-25` identifies the fallback handshake of the Python tutorial client for the Model Context Protocol (MCP), built with Python MCP SDK 2.4.0 or higher. It is used for older servers. The client's first choice when it connects is the newest MCP protocol version that both the client and the server support, and it drops back to the `2025-11-25` handshake when the server on the other side is an older one.